Preparing people across healthcare for future AI is a job that today's AI should already be doing, and that requires an ever-adapting user experience. Product design therefore has to change stage by stage while both models and agentic capabilities keep getting better. This was the position of Epic's Seth Hain, SVP of R&D, who said in a Q&A with Anthropic that the question takes up much of the time of a number of people at Epic.